# Lesson: telling signal from noise in prompt cache benchmarks

Anthropic compared three prompt cache strategies on Claude Sonnet 5.5: the 5-minute duration, the 1-hour duration, and keep-alive requests, which are extra calls that refresh a 5-minute entry. The workload was a 20-issue triage job, with a 5-issue subset for the 20-minute and 45-minute pauses. Most cells hold only three sessions, so each result needs weighing.

**The noise floor.** When no turn is paused, keep-alive has nothing to send and becomes the plain 5-minute setting. These two identical strategies nevertheless differed by as much as 23% inside a single run. A gap of a few percent in a three-run average is therefore not a clear effect.

**A solid result.** With 2-minute pauses, the 5-minute setting cost 21% to 24% less than the 1-hour setting in every run. The figure is consistent, and it sits near the roughly 20% that the 1-hour write price alone predicts for an unpaused session.

**A result within variation.** With 5% of turns paused, the 5-minute setting ranged from 2% cheaper to 12% dearer. The random draw put those pauses on small prefixes, where an expiry rewrites little. Re-billing the same tokens at 1-hour prices left a gap of about 1%.

**A result that firms up as pauses lengthen.** With a pause before every turn, each keep-alive session was compared with the 1-hour session of the same run:

- At 6 minutes, keep-alive cost about the same to 10% more (two sessions only).
- At 20 minutes, it cost about the same to 16% more.
- At 45 minutes, it cost 64% to 80% more.

The 45-minute range is the only one of these three whose low end is far from zero.